**Where the key goes in the request**

An IT operations analyst named Hana is wiring a dashboard tool to pull project activity for her company's Claude Enterprise organization. The tool's setup form asks for a header name and a header value for credentials, and she is unsure what to type.

For the Claude API's Get Chat Project Usage endpoint, `GET /v1/organizations/analytics/apps/chat/projects`, Anthropic's example request passes the API key as a bearer token. The header name is `Authorization`, and the value is the word `Bearer` followed by the key:

```bash
-H "Authorization: Bearer $ANTHROPIC_API_KEY"
```

Hana also has to check which key she uses. This endpoint requires an API key with the `read:analytics` scope, so a correctly formatted header is not enough if the key lacks that scope. The endpoint is available to organizations on a Claude Enterprise plan.